Thin slivers or fat windows: that is the contrast between clustering and spreading forbidden positions in a one-per-row/one-per-column problem. A symmetric placement lines the forbidden positions up as one contiguous band, so the free space around it is narrow. Scattering them opens wide free areas. If the goal is to maximize the size of tiles, intervals or independent sets under that constraint, the symmetric option deserves suspicion. This advice appears under "When to suspect this" in the "spread vs cluster" pattern of the math-olympiad skill, in the GitHub repository anthropics/claude-plugins-official.